`kubectl -n mcp-tunnel delete secret tunnel-setup --ignore-not-found` opens the command sequence that stores a setup token for a Claude Enterprise MCP tunnel on Kubernetes. It removes any earlier `tunnel-setup` Secret. The subshell that follows reads the Owner's token at a prompt and creates the Secret only when the input isn't empty. Run it in bash or zsh:

```bash
kubectl -n mcp-tunnel delete secret tunnel-setup --ignore-not-found
(
  printf 'Setup token: '; read -rs TOKEN; echo
  [ -n "$TOKEN" ] && printf %s "$TOKEN" |
    kubectl -n mcp-tunnel create secret generic tunnel-setup \
      --from-file=setup-token=/dev/stdin
)
```

Paste the token when prompted. On success, `kubectl` prints `secret/tunnel-setup created`.